# Irreversible steps in customer-managed encryption for Claude

Setting up a customer-managed encryption key (CMEK) from Azure Key Vault includes one action that cannot be taken back. Its position in the process depends on the product.

On Claude Platform, the permanent action is attaching the key to a workspace. Afterward the key can be neither detached from that workspace nor swapped for another. The Claude Console puts a confirmation in front of it. An administrator picks the workspace from the dropdown at the top of the Data retention page, chooses the key under **Encryption key**, and clicks **Save**. A checkbox then asks the administrator to confirm having read the CMEK documentation, and **Confirm** completes the attachment. The message **Workspace settings updated.** follows. After the key takes effect, Anthropic's calls to it show up in the cloud provider's audit log. Organizations on legacy zero data retention have two more steps: selecting **Standard data retention** so that the key setting appears, and accepting the data retention terms after saving.

On Claude Enterprise, the permanent action is adding the key. CMEK there covers the entire organization, which can hold a single key, and that key cannot later be removed or exchanged. The effect reaches every user, because adding the key disables or alters some features. An organization that wants a trial run should do it in a separate organization.

The two products share one consequence. If the key is deleted, Anthropic has no means of recovering the data that the key protects.

| Product | Permanent action | Scope |
| --- | --- | --- |
| Claude Platform | Attaching the key | One workspace |
| Claude Enterprise | Adding the key | The whole organization |